**I dropped `top_p` and `top_k` for Claude Sonnet 5.6 but kept `temperature`, since every model takes that one. Good enough?**

Remove `temperature` too. Claude Sonnet 5.6 expects all three sampling parameters, `temperature`, `top_p` and `top_k`, to be left out, and a Messages API request that includes any of them can return a 400 error. A Python call without them looks like this:

```python
client.messages.create(
    model="claude-sonnet-5-6",
    max_tokens=4096,
    messages=[{"role": "user", "content": "..."}],
    output_config={"effort": "medium"},
)
```

If you call Claude through a framework or gateway that adapts requests by model ID, use a release that recognizes `claude-sonnet-5-6`. One that doesn't know the ID might send settings that the model rejects, even after you've cleaned up your own code.